**Why MCP servers vanish after an update**

If a session had two MCP servers and an update sent an `mcp_servers` array containing only a third, the session ends up with that third server alone. The same happens with `tools`. To avoid the loss, read the session with `GET`, add the new entry to the existing array, and send the complete array with `POST`. Claude Managed Agents, currently in beta, applies full-replacement semantics to both fields.